The Otto Travel plugin for Claude handles changed plans through requests made in the conversation. Its marketplace listing, under the question "Plans changed?", says a user can reschedule or rebook a flight, extend a hotel stay by a night, or cancel, "all by asking." One sample request from the listing shows the flight case: "Have Otto move my Thursday flight to Friday".